For some changes you want to see the approach before Claude begins carrying it out. Claude Code supports that by having Claude read the files and put forward a plan ahead of doing the work. The setting is called plan mode, and it is selected by passing `plan` to the `--permission-mode` flag:

```bash
claude --permission-mode plan
```

The indicator `⏸ plan mode on` appears in the status bar for as long as the mode stays active.